"Which budget does this come out of?" asks the operations lead at a wildlife-conservation nonprofit, after a developer proposes added safeguards for the internal Claude tool that drafts grant reports. The developer had assumed a new subscription fee from Anthropic.

Enterprise Frontier Safeguards (EFS), which is in beta on Claude Platform, has no charge from Anthropic. The spending lands on the nonprofit's cloud account, where its Amazon S3 or Google Cloud Storage bucket lives. The cloud provider bills for four things: storage, reads, writes and key operations. Any applicable network transfer is billed on top, and because Anthropic reads and writes the bucket from its own regions, those transfer costs can be affected. The developer answers that the EFS line belongs in the cloud infrastructure budget and estimates it from the provider's prices.